**We run Claude Sonnet 4.6 in `us-east5` on Google Cloud. Moving to Claude Sonnet 5.6 should only mean swapping the model ID, correct?**

You need to change the region value too. `us-east5` is a regional endpoint, meaning it targets one named region, and on Claude Models on Google Cloud (Google managed) regional endpoints stop at Claude Sonnet 4.6 and earlier models. Claude Sonnet 5.6 is newer, so call it through the global endpoint (`"global"`) or a multi-region endpoint (`"us"` or `"eu"`). This Python example uses the US multi-region endpoint:

```python
from anthropic import AnthropicVertex

client = AnthropicVertex(project_id="MY_PROJECT_ID", region="us")

message = client.messages.create(
    model="claude-sonnet-5-6",
    max_tokens=1024,
    messages=[{"role": "user", "content": "Hey Claude!"}],
)
print(message)
```